**Handling Grafana alert rules in bulk**

When the unit of work is a full group of alert rules that share one interval, Grafana's provisioning API lets a caller read or write the group at once by naming its folder UID and group in the path: `GET/PUT /api/v1/provisioning/folder/{folderUid}/rule-groups/{group}`. When the goal is a YAML or HCL copy of the rules, the grafana-api skill of Anthropic's `grafana` plugin points to `GET /api/v1/provisioning/alert-rules/export`, whose documented parameter is `format=yaml`.